**The life of a beta batch, stage by stage**

A Message Batch in the Claude API is a set of Messages API requests submitted together and processed asynchronously. In the Claude Go SDK, its life has four stages: describing requests, creating the batch, polling it, and reading results. When the batch needs a beta feature, the program uses `client.Beta.Messages.Batches` in place of `client.Messages.Batches`, and each stage uses `Beta`-prefixed types.

| Stage | Standard type | Type for a beta batch |
|---|---|---|
| One request | `MessageBatchNewParamsRequest` | `BetaMessageBatchNewParamsRequest` |
| Its parameters | `MessageBatchNewParamsRequestParams` | `BetaMessageBatchNewParamsRequestParams` |
| Its messages | `MessageParam` | `BetaMessageParam` |
| Creation | `MessageBatchNewParams` | `BetaMessageBatchNewParams` |
| Polling | `MessageBatchGetParams` | `BetaMessageBatchGetParams` |
| Fetching results | `MessageBatchResultsParams` | `BetaMessageBatchResultsParams` |
| A success | `MessageBatchSucceededResult` | `BetaMessageBatchSucceededResult` |

**Describing requests.** The prefix reaches three levels deep. The request, its parameter struct and the values in that struct's `Messages` field all change type, so a helper that returns `MessageParam` values supplies the wrong type for a beta batch.

**Creation.** This is the stage at which betas are named. `BetaMessageBatchNewParams` carries `Betas`, a slice of `anthropic.AnthropicBeta`, which means that the list is stated at the level of the batch.

**Polling and results.** The `Beta` types continue after the batch exists. A polling loop passes `BetaMessageBatchGetParams` after the batch ID, and the results call passes `BetaMessageBatchResultsParams`. Both structs are supplied even when empty, since every service method takes a params struct after the ID. The type switch that sorts results matches a successful one as `BetaMessageBatchSucceededResult`. Results arrive in any order, so they are keyed by `CustomID` and never by position.